Events about attestations, the recorded statements that people make about an organization's security controls, can be read on their own from the Compliance API Activity Feed. These Security posture events share one activity type, so a single filter value isolates them from everything else in the feed. Send the `activity_types[]` parameter on the activities endpoint with the type name `org_security_control_attestation_updated`:

```text
GET /v1/compliance/activities?activity_types[]=org_security_control_attestation_updated
```